**Get Service Account: optional headers**

Get Service Account, the beta Claude API endpoint `GET /v1/organizations/service_accounts/{service_account_id}`, accepts two optional headers. `anthropic-version` is a string, for example:

```bash
-H 'anthropic-version: 2026-10-21'
```

`anthropic-beta` is an array of AnthropicBeta values. These optional headers are separate from authentication, which is mandatory: the request needs an OAuth access token with the `org:admin` scope, and an Admin API key is not accepted.